**Q: We're on a Claude Team plan and still see separate Chat and Cowork options. My project is tied to a local folder, and I can't get a Cowork session going in it on the web. Are there other restrictions I should know about?**

Separate **Chat** and **Cowork** options mean that you have the legacy Claude interface, where two limits apply on Team and Enterprise plans. You ran into the first: a project tied to a local folder supports Cowork sessions on desktop only, so use Claude Desktop for that project. The second concerns computer use, where Claude clicks, types, and navigates your screen. It doesn't work in tasks started with the **Cowork** option.